`access_not_configured` and `admin_policy_enforced` are examples of error codes on Google's "Access blocked" page. In Claude Models on Google Cloud (Anthropic managed), that page appears when Google blocks a person from the Claude Console. Besides the code, the page can carry a message from the administrator or offer a way to request access. The block goes away when the administrator allows the Claude Console app in the Google Admin console.